**Q: The `/ip-legal:clearance` triage flagged a knockout issue on our proposed name. Options?**

A knockout issue is an intrinsic bar in the mark itself, such as being generic, descriptive, deceptive, geographic or a surname. For that outcome, the clearance skill in the ip-legal plugin of Anthropic's claude-for-legal GitHub repository gives two paths. You can reframe the mark, or you can accept the descriptiveness bar and plan for secondary meaning over time. The skill also says to route the mark for attorney review before adopting it. Its memo template shows sample wording for this case: "Reframe the mark — current form is descriptive and will require secondary meaning". The output is a first-pass triage and not a clearance opinion.